**Why no Purview configuration is needed for labels in Claude**

Because a Microsoft Purview sensitivity label, such as Confidential, comes from the uploaded file itself, an organization has nothing to set up in Purview before the label can be reported for a file uploaded to Claude. There is also no setting to switch on. According to Anthropic's announcement of Dec 9, 2026, both points apply to the beta that lets eligible Claude Enterprise organizations see these labels through the Compliance API.